**Who decides whether a tool call may proceed**

The decision logic for approvals belongs to the developer: a yes/no prompt, a list of permitted tool names, or another rule. In a Python client for Claude Managed Agents with async tools, several calls can seek approval concurrently, so the reference client holds a `threading.Lock` while deciding and a person faces a single prompt. If the prompt crashes, the answer becomes `"deny"`; an unattended run should deny as well. On a yes, the client first records the call's ID in its `approved` set and then sends the `"allow"` confirmation. The function that plugs into this frame is `approve(call)`.